**`{"INVALID_JSON": ...}`: shape, placement and escaping**

`{"INVALID_JSON": "<the unparseable input you received>"}` is the one-key object for returning broken input from Claude's fine-grained tool streaming. It is serialized to a string and becomes the `content` of a `tool_result` block with `is_error` set to `true`. A JSON library should build it, because string concatenation can leave quotes and other special characters in the bad input unescaped. In Python, with `raw_input` holding the accumulated text:

```python
content = json.dumps({"INVALID_JSON": raw_input})
```

A strict tool call whose block stays open does not get this wrapper. It is left out of the next request.